**My Claude Code mod does work on a timer. Does the test really have to sit and wait for it to fire?**

No. Give the test a clock that it controls. Import `mock` from `claude-code/testing` and call `mock.clock(on)`, which answers every `$.clock` call that the mod makes. The mock clock starts at `0` and moves only when your test moves it.

```typescript
import { expect, mock, test } from 'claude-code/testing'

test('timer work', async ($, on) => {
  const clock = mock.clock(on)
  // Fire the event that starts the timer, then move time
  await clock.advance(1000)
})
```

To start at another time, pass it in milliseconds, as in `mock.clock(on, { now: 5000 })`. Without the mock clock, a mod's `$.clock.now()` call fails in a test with `no implementation for clock.now`.